`{"type": "disabled"}` is not a valid `thinking` value on Claude Opus 5.6, Claude Sonnet 5.6 or Claude Opus 5.5. The Claude API returns a 400 for it at every effort level, and returns a 400 for a thinking budget as well. Thinking is always on for these three models. A valid request either omits `thinking` or sends `{"type": "adaptive"}`, and the two forms are equivalent. This Python SDK call omits it:

```python
response = client.messages.create(
    model="claude-opus-5-6",
    max_tokens=16000,
    messages=[{"role": "user", "content": "Why does this loop never end?"}]
)
```